**Admin scope for changing Zoom Events ticket types**

Creating, updating and deleting a ticket type in Zoom Events are three of five APIs grouped under one admin write permission. The other two change registration questions, one for a whole event and one for a single ticket type. According to the classic OAuth scopes reference in the Zoom plugin for Claude, found in the anthropics/knowledge-work-plugins repository, the scope carrying these five APIs is `zoom_events_ticket_types:write:admin`, labelled "View and manage event ticket types".